**Q: After wrapping my subagent as a tool, every eval task that calls it passes. So I can skip those traces and only read the failures?**

No. Step 4 of the skill in Anthropic's single-agent-loop-kit says to open the trace of every task that calls the tool, even if it passed. The change adds two handoffs, and a wording check can pass while one of them drops something. Going in, check whether the call carried every fact the subagent needed. Coming out, check whether the conclusion, with its caveats, reached the customer's reply unchanged. The skill's concrete test for the second one is to count the caveats in the tool's result and then count them in the reply.